Mei runs community programs for an indie game studio, where all team conversation happens in Discord. A friend at another company uses the productivity plugin from anthropics/knowledge-work-plugins with Slack, and Mei wants to know whether her own messaging setup fits it too.

Team messaging falls under the plugin's chat category, which plugin files refer to with the placeholder `~~chat`. The server included for that category is Slack, so her friend is using the pre-configured choice. The plugin's CONNECTORS.md file lists two other options for chat: Microsoft Teams and Discord. Mei's tool is therefore named as an option, though it is not the included server. Because any MCP server in a category works, a Discord MCP server that she connects is what `~~chat` would stand for in her case, just as it stands for Slack in her friend's.